After a long argument among volunteers about delivery routes, Daniel, who coordinates a food bank, needs a record that he can file. He has the thread and is unsure how to word the request so that he gets facts without a retelling.

Claude Cowork has a suggested prompt for turning a thread into an entry in a decision log, the running file of a team's decisions. With his Decisions/ folder open to Claude in the Claude desktop app, Daniel copies this in:

```
Tell me what was actually decided, who owns each next step with the date they committed to, and what's still open or contested. Append it to the decision log: decision, owners, open questions, links back to the source messages. No commentary, just the record.
```

The prompt sets both the content of the entry and its destination, the existing log.